`Fallbacks` and `lib/betafallback` are the Claude Go SDK's two routes to a refusal fallback, meaning a second model that serves a request after Claude Fable 5.2 (`claude-fable-5-2`) declines it on policy grounds. `Fallbacks` is a server-side beta parameter, documented only for the Claude API and Claude Models on Google Cloud (Anthropic managed). `lib/betafallback` supplies client-side middleware, which is the one to register on every other platform.

```go
option.WithMiddleware(betafallback.BetaRefusalFallbackMiddleware(...))
```

When the client has a `bedrock.With...` or `vertex.With...` option, the middleware must precede it in `anthropic.NewClient`, or it silently does nothing.